**Can the new Anthropic service account keep the old one's name when Terraform force-replaces it with `create_before_destroy`?**

It can't in that apply. Two service accounts that aren't archived can't share a name. With `create_before_destroy`, Terraform creates the new `anthropic_service_account` before it archives the old one, so both would hold the name at once, and creating the new account fails.

Give the new account a different `name` in the apply that replaces the old one, for example `deploy-bot-2` in place of `deploy-bot`. Remember too that this resource in the Anthropic Terraform provider has `deletion_protection`, which defaults to `true`. A forced replacement fails at apply while it's on, so turn it off in an earlier apply.